To see how many input tokens a Claude request takes once a client tool is attached, Python code sends the tool definition together with the conversation:

```python
client = anthropic.Anthropic()

weather_tool = {
    "name": "get_weather",
    "description": "Get the current weather in a given location",
    "input_schema": {
        "type": "object",
        "properties": {
            "location": {
                "type": "string",
                "description": "The city and state, e.g. San Francisco, CA",
            }
        },
        "required": ["location"],
    },
}

response = client.messages.count_tokens(
    model="claude-opus-5-6",
    tools=[weather_tool],
    messages=[{"role": "user", "content": "What's the weather like in San Francisco?"}],
)
print(response.json())
```

The estimated total for `claude-opus-5-6` is `{ "input_tokens": 403 }`. Definitions travel in the `tools` parameter of `client.messages.count_tokens`, which supports client tools and the advisor tool but no other server tool.